**Q: Which platforms give me Claude web search in both Managed Agents and plain Messages calls? Any model restrictions?**

Three platforms offer the web search tool through both the Messages API and Managed Agents, on all models: the Claude API, Claude Platform on AWS, and Claude Models on Google Cloud (Anthropic managed).

On Microsoft Foundry (hosted on Anthropic), the tool is available through the Messages API, also on all models. Check the hosting variant carefully: Microsoft Foundry (hosted on Azure) and Claude Models on Google Cloud (Google managed) offer only the basic `web_search_20250305` version through the Messages API. Dynamic filtering, where Claude filters search results with code, separately requires Claude 4.6 or later models or Claude Mythos Preview.